The AirOps AI Marketing Platform, listed in the Claude Marketplace and powered by Claude, helps users engage key communities, according to AirOps. The company describes this as participating in forums, Reddit, and review sites. The stated purpose of that participation is to influence two things: buyer journeys and AI citations.